**`anthropic.BetaMCPToolsetParam`, field by field**

In the Anthropic Go SDK, `BetaMCPToolsetParam` configures the tools of one server for the Claude API's MCP connector (beta). It enters the `Tools` slice through the `OfMCPToolset` variant of `anthropic.BetaToolUnionParam`.

- `MCPServerName` selects the server.
- `DefaultConfig`, of type `anthropic.BetaMCPToolDefaultConfigParam`, holds the default tool setting.
- `Configs`, of type `map[string]anthropic.BetaMCPToolConfigParam`, holds settings for individual tools, keyed by tool name.

```go
{OfMCPToolset: &anthropic.BetaMCPToolsetParam{
    MCPServerName: "my-server",
    DefaultConfig: anthropic.BetaMCPToolDefaultConfigParam{Enabled: anthropic.Bool(false)},
    Configs:       map[string]anthropic.BetaMCPToolConfigParam{"search_tickets": {Enabled: anthropic.Bool(true)}},
}}
```